Can a dog-grooming salon keep trusting a client's email address weeks after login? Its booking app renews Claude logins in the background and shows a check mark beside confirmed addresses.

With signing in with Claude (beta, so behavior can change), a refresh whose scopes include `openid` and `email` returns an ID token holding the account's current address. That token never has `email_verified`, and the gap shows nothing about verification. At each sign-in, save the address and whether the ID token included `email_verified`, then compare after a refresh:

```python
# At each sign-in
saved_email = claims["email"]
saved_verified = "email_verified" in claims

# After a refresh
if refreshed_claims["email"] == saved_email:
    verified = saved_verified
else:
    verified = False
```

An unchanged address keeps whatever status it had at sign-in. A different address counts as unverified, so the check mark comes off.